**Research that builds on its own earlier findings**

Some investigations unfold over several turns, for example analyzing a chart and then searching the web for data that puts the chart's findings in context. The second step has to remember the first. The same need arises when research is refined iteratively or when a complex analysis depends on context held throughout. The stateless `query()` function of the Python Claude Agent SDK starts independent sessions, so these cases call for the stateful `ClaudeSDKClient`.